The `caching` parameter of the advisor tool (Claude Messages API, beta header `advisor-tool-2026-03-01`) turns on prompt caching for the advisor model's own transcript across calls within a conversation. The advisor is the model that the executor consults for guidance. `caching` accepts an object or null and defaults to `null`, which means off. The object's shape is `{"type": "ephemeral", "ttl": "5m" | "1h"}`.

```json
{
  "type": "advisor_20260301",
  "name": "advisor",
  "model": "claude-opus-5-6",
  "caching": {"type": "ephemeral", "ttl": "5m"}
}
```